**Too small, or too large?**

Two professors compare notes over lunch. One is a newly hired statistician who hasn't recruited any students yet and doubts that a group subscription would take a single person. The other directs a neuroscience lab that has grown to 22 people and worries that she has too many.

Both headcounts fit the Claude Team plan for scientists, the discounted Team subscription for verified academic and non-profit research groups. It allows from 1 to 25 seats per group. The statistician can apply as a principal investigator, hold one seat, and add postdocs, graduate students, and researchers as they arrive. The neuroscientist can seat all 22 members and has three seats left.

If her lab grew to 30 people, the 25-seat maximum would leave five of them without a seat in the group.